**Interactive Brokers (IBKR) in the Claude marketplace: an overview**

The Claude marketplace carries a listing for Interactive Brokers, abbreviated IBKR, under the tagline "Trade, invest, analyze, and manage global markets." The integration it describes lets a person connect an Interactive Brokers account to Claude and then manage the portfolio in that account through natural language.

According to the listing, the questions a connected user can put to Claude fall into two groups. The first concerns the account itself: positions, balances, P&L (profit and loss), allocations and open orders. The second concerns the market, where the user can request real-time quotes and historical market data.

Trading is handled differently from these lookups. A user can prompt Claude to draft trade instructions, and the listing's own example is "Buy 100 shares of AAPL at a limit of $200". The drafted instructions are sent to the user's IBKR account, where they wait for the user's review and approval. The listing is explicit on the boundary: "Claude never submits orders directly to the market."

Two notices accompany the description. One says that any trading symbols displayed or discussed are for illustrative purposes only and are not intended to portray recommendations, which covers the AAPL symbol in the example prompt. The other is the short statement "Member SIPC."